Tomasz, a graduate student writing about protocol design, keeps running into the same argument: should reusable agent instructions get their own building block in the Model Context Protocol (MCP), or can the existing building blocks carry them? He wants to cite where that debate started.

The thread to cite is SEP-2076, titled "Agent Skills as a First-Class MCP Primitive", which is pull request 2076 in the modelcontextprotocol/modelcontextprotocol repository on GitHub. Agent skills are rich, structured instructions for agent workflows. SEP-2076 raised open questions about whether existing MCP primitives suffice for skills, or what conventions should be standardized. The Skills Over MCP Working Group emerged from that discussion. Tomasz should keep the two proposal numbers apart in his paper: SEP-2076 is where the questions were raised, while SEP-2640 is the Skills Extension proposal that reached Final status.